**Seeing and removing files with the Anthropic Python SDK**

*After a week of testing Agent Skills, I've lost track of my files. Can I see what's there and get rid of the ones I'm done with?*

Both are Files API operations. In the Anthropic Python SDK, iterating over `client.files.list()` gives you all files, and each one has a `filename` and a `created_at` value. Deleting is done by ID with `client.files.delete`:

```python
client = anthropic.Anthropic()

for file in client.files.list():
    print(f"{file.filename} - {file.created_at}")

file_id = "file_011CNha8iCJcU1wXNR6q4V8w"
client.files.delete(file_id=file_id)
```

For documents made by a Skill, the `file_id` is the value that came back inside the code-execution tool result blocks of the Messages API response.